**`"titles"` vs `"summarized"`: what does each do to a progress update block?**

Both are values of the thinking `display` setting in the Claude API. Progress updates (beta) are the short between-tool notes that supported models, such as Claude Fable 5, write as `thinking` blocks.

- **`"summarized"`**: update blocks carry text, but nothing marks them as different from reasoning blocks. An app can't reliably pick out only the updates.
- **`"titles"`**: an update block holds at most one thinking title.

If the aim is to separate updates from reasoning, `display: "updates"` fits better. Combined with the `thinking-display-updates-2026-08-18` beta, it makes every `thinking` block that has text a progress update.